**Decision guide: when to use async tools with Claude**

Async tools, which Anthropic launched on December 9, 2026, let Claude continue a task while a tool call is still running. These questions help decide whether they suit an agent.

**Is the model supported?** At launch, the feature required Claude Opus 4.8 or a newer model. The behavior described below applies to those models.

**Is the tool call a good candidate?** Anthropic names three good uses: running tests, analyzing large datasets, and searching across many documents.

**Does Claude have something else to do?** Anthropic attaches a condition to all three of those uses. They are good fits as long as Claude has other work to do while the tool calls run. A search across many documents meets the condition when the task also includes work that can proceed before the search returns.

**Do the tools need rewriting?** They do not. Existing tool definitions can stay as they are.

**Must every result be deferred?** The choice is made one call at a time. A developer can send one call's result later and return another call's result in the usual way.

**Is the agent built on Claude Managed Agents?** In that product, which was in public beta at the launch, the developer turns async tools on when creating a session. From then on, Claude and its subagents can keep working as their tools run. Claude can also respond to the user's messages during that time.